`x-api-key` is the header that carries an API key in a cURL call to the Claude Messages API. It travels with two other headers, `content-type: application/json` and `anthropic-version: 2026-10-21`, in a `POST` to `https://api.anthropic.com/v1/messages`. The JSON body names the model, sets `max_tokens` and lists the `messages`. Here the key comes from the `ANTHROPIC_API_KEY` environment variable:

```bash
curl https://api.anthropic.com/v1/messages \
  -H "content-type: application/json" \
  -H "x-api-key: $ANTHROPIC_API_KEY" \
  -H "anthropic-version: 2026-10-21" \
  -d '{
    "model": "claude-opus-5-6",
    "max_tokens": 1000,
    "messages": [
      {"role": "user", "content": "Explain how tides work."}
    ]
  }'
```